**We're having trouble with Auto mode behind our LLM gateway. In Code people see "Connection problem" cards, and in tasks there's a "connection lost" API error first. Is the gateway garbling the review results?**

Those symptoms point to responses that are cut short rather than to unreadable verdicts. In Claude Desktop on third-party (3P), `Connection problem` cards in Code, or a task that first shows `API Error: Connection lost mid-response`, mean that the responses end before the verdicts of the provider's Auto mode review arrive. Treat it as a streaming and timeout issue and check those settings for your gateway.

The unreadable-verdict case looks different: actions show as `Blocked`, followed by `Auto mode’s safety check was unavailable` or `Auto mode is unavailable`.